**`forceLoginMethod` and first-time sign-in**

`forceLoginMethod` is one of Claude Code's managed settings that can restrict sign-in. For third-party deployments, Claude Desktop v6.6395.0 (2026-11-17) changed first-time sign-in where such settings restrict it. A person with no third-party setup yet can't use a Claude API key. That person also can't use Claude Console sign-in if the settings require another method. Setups in use and other providers keep working.